**How the Claude mobile app learns a user's age**

*Question:* Okay, I'm really puzzled here. The Claude app on my phone seems to know something about my age, and I can't work out where it would get that. Is it guessing?

*Answer:* The information comes from your app store. New laws in certain US states require app stores to verify the ages of their users and to share that information with app developers. Claude uses what the store shares to enforce its minimum age requirement, which is 18 for creating and using a Claude account. If the App Store or Play Store identifies you as under 18 from your account information, the Claude mobile app shows the age restriction message.